**Classifier fields on Claude Code's OpenTelemetry `tool_decision` events**

`classifier_verdict`, `permission_mode` and `classifier_category` are fields that Claude Code 2.1.301 (October 15, 2026) added to OpenTelemetry `tool_decision` events. The first two let auto mode classifier decisions be told apart from permission rules. The third names the built-in rule that a classifier block matched, and it is included when this variable is set:

```bash
export OTEL_LOG_TOOL_DETAILS=1
```